**From three supplier sites to one table**

Every month, the owner of a small bakery copies shipping estimates from her packaging suppliers' websites into a spreadsheet by hand. Claude's built-in browser, a browser that opens beside the conversation in Claude Desktop, can take over that chore.

She doesn't launch the browser herself. In Claude Desktop she describes what she wants from the web, for example:

> *Compare delivery times on these three suppliers' sites and put them in a table.*

The browser opens for her, Claude visits the sites, and the finished table appears in the conversation. She keeps the desktop app open and online while Claude browses.

The built-in browser comes with Claude Desktop for macOS, Windows, and Linux (beta). It's available on Pro, Max, Ultra, Team, and Enterprise plans, unless an organization's owner has turned it off.